A prompt and its billing record are handled by different companies when Claude is bought through AWS Marketplace and run by Anthropic. Metadata about identity and billing goes to AWS, which processes it under the marketplace model. The inference input and the model's output go to Anthropic as data processor, and the customer falls under Anthropic's data use terms. This division of responsibility applies to Claude Platform on AWS.